# How to turn off an API key with the Claude API

An API key in your organization can be switched off through the Claude API's Disable API Key endpoint. The key stays off until it is enabled again.

**1. Find the key's ID.** The endpoint identifies the key by one path parameter, `api_key_id`, which is a string. An ID looks like `apikey_01BcDeFgHjKmNpQrStUvWxYz`. Store it in a shell variable named `API_KEY_ID`.

**2. Send the request.** The method is `POST` and the path is `/v1/organizations/api_keys/{api_key_id}/disable`. With curl:

```bash
curl https://api.anthropic.com/v1/organizations/api_keys/$API_KEY_ID/disable \
    -X POST \
    -H 'Content-Length: 0' \
    -H 'anthropic-version: 2026-10-21' \
    -H "Authorization: Bearer $ANTHROPIC_API_KEY"
```

Two variables appear in this command, and they do different jobs. `$API_KEY_ID` goes in the URL and names the key to turn off. `$ANTHROPIC_API_KEY` goes in the `Authorization` header as a bearer token and is the credential for the call. No request body is sent, and the command sets `Content-Length: 0`. The `anthropic-version` header is optional on this endpoint; here it is set to `2026-10-21`.

**3. Know what changes.** Disabling moves the key's `status` to `inactive`. From then on, the Claude API refuses requests that use the key, so an application that still holds it will have its calls rejected.

**4. Read the status.** A successful call returns the key as an `APIKey` object. Its `status` field has four possible values: `"active"`, `"archived"`, `"expired"` and `"inactive"`. The last of these is the one that a disabled key carries.